`POST /rest/api/v1/search` is the Glean Client REST API endpoint that retrieves ranked results from the index for a query and optional filters. The enterprise-search skill's API reference lists seven request fields. `query` holds the search terms and is required for meaningful results. `pageSize` sets how many results to return, though servers may return fewer. `cursor` handles pagination and `requestOptions` holds filters and hints. `timeoutMillis` is a server-side timeout that yields `408` if exceeded. `maxSnippetSize` is a hint for snippet length in characters, and `disableSpellcheck` tells the server not to auto-correct the query.